**Claude Tag ignores one channel. What decides where it responds?**

Check three things for that scope (the Slack page, the workspace, or the channel) on the Claude Tag admin page. First is the enable switch: `Enable Claude Tag in Slack` on the Slack page, `Enable Claude Tag in this workspace`, or `Enable Claude Tag in this channel`. Second is `Claude Tag version` under `Advanced`, which is `New`, or `Inherit` to take the parent scope's value. A scope still on `Legacy`, the earlier per-user Claude in Slack, replies in channels only with a retirement notice. Third, if the channel includes guests or is a Slack Connect channel shared with another company, `How should Claude work in channels with guests` also decides whether it answers.